**I turned on a few skills in my claude.ai account. Are those only for the web, or will I see them in my terminal too?**

They reach the terminal as well, provided you sign in with the same account. Skills enabled for your claude.ai account load in three kinds of session:

- Cowork sessions
- Cloud sessions
- Claude Code terminal sessions where you sign in with that account

The sign-in condition is the one to check if they don't show up locally. On your machine, Claude Code uses `~/.claude/skills/synced/` for the skills it downloads from claude.ai. Account skills cover ground that personal skills don't: a skill you save yourself under `~/.claude/skills/<skill-name>/SKILL.md` works in your projects on that machine but not in Cowork or cloud sessions.